Which actions may an unattended Claude Fable 5 agent take without checking first? The suggested permission extends to those meeting two conditions: they can be reversed, and they follow from the original request. The model is also told why questions are costly in this setting:

```text
You are operating autonomously. The user is not watching in real time and cannot answer questions mid-task, so asking "Want me to…?" or "Shall I…?" will block the work.
```

Those lines open the system reminder recommended for autonomous pipelines built on Claude Fable 5.